# Sizing and Dividing a Marketing Budget in the campaign-plan Skill

Anthropic's marketing plugin, published in the `anthropics/knowledge-work-plugins` repository, includes a skill called campaign-plan that generates campaign briefs. Its planning reference treats budgeting at several levels, from the size of the whole marketing budget down to the spend on a single paid channel.

The broadest level is the percentage-of-revenue method, which sizes marketing spend as a share of what the company earns. The skill cites an industry benchmark of 5-15% of revenue. Business-to-business (B2B) companies typically fall at 5-10%, and business-to-consumer (B2C) companies at 10-15%. Startups and growth-stage companies often go higher, investing 15-25% of revenue in marketing. Once the total is set, the skill advises allocating it across brand marketing, which is long-term, and performance marketing, which is short-term.

A second level, the channel allocation framework, divides the budget among five categories. The skill calls it a common starting framework, to be adjusted based on goals and historical data.

| Category | Percentage of budget | Examples |
|---|---|---|
| Paid acquisition | 30-40% | Search ads, social ads, display |
| Content production | 20-30% | Blog, video, design, ebooks |
| Events and sponsorships | 10-20% | Conferences, webinars, meetups |
| Tools and technology | 10-15% | Analytics, automation, CRM |
| Testing and experimentation | 5-10% | New channels, A/B tests, pilots |

The narrowest level comes from the skill's budget optimization principles. A planner begins with the channel they have the highest confidence in and allocates 60-70% of the paid budget to it. That percentage applies to the paid budget, not to the marketing budget as a whole. The same principles say to reserve 15-20% for testing new channels or tactics.